# One Name, Several Exams: How `bar-prep-questions` Sorts Bar Exam Structures

The `bar-prep-questions` skill, part of the Law Student plugin in Anthropic's claude-for-legal GitHub repository and invoked as `/law-student:bar-prep-questions`, starts from a premise: the bar exam is a family of exams. A rule that is "correct" on one can be "wrong" on another. The skill therefore keeps two issues apart. Exam structure asks what the student's jurisdiction administers. Rule content asks where the majority rule, the Uniform Bar Exam (UBE) default and the jurisdiction's own rule part ways. On structure, the skill describes four groups.

**Pure UBE.** These jurisdictions give the UBE's three parts, the MBE, the MEE and the MPT, under a single set of rules. No state-specific content is tested.

**UBE with a state component.** Many UBE states also require a separate piece on state law, such as the NY Law Exam or the DC Mandatory Course. The component is pass/fail or supplementary, and it is not graded into the UBE score.

**State-specific exams.** California runs its own non-UBE exam, which the skill describes as the GBX, essays on California-specific subjects and a Performance Test. Those subjects are Community Property, CA Civil Procedure/Evidence distinctions and CA Professional Responsibility. Louisiana gives a civil-law exam that has almost nothing in common with the UBE. Florida, Virginia and several other states keep state-specific essay days alongside or instead of the MEE.

**NextGen.** Rolling out starting July 2026, the NextGen exam uses an integrated foundational-concepts format. It drops Trusts & Estates, Family Law, Conflict of Laws and Secured Transactions as standalone tested subjects.

Claude is told to confirm which structure applies before it generates any questions, and not to assume one.